**No browser toolset in a Managed Agents setup**

To have Claude click, type and read inside a browser that your application runs, the route is a Messages API request, since Claude Managed Agents doesn't provide this capability. The model matters too: only select models qualify, and a model supported on one platform may be missing on another, so check the pairing you plan to use. The capability in question is the browser use tool, `browser_toolset_20260801`.